Within 2% on cost and an exact tie on the held quality gate: those were the results when one measured Claude prompt was run with and without its forced-reasoning ritual, both times on a cleaned opener. The conclusion was that the ritual carried no weight, with the limit that this holds only at the scale the test could detect. Running a cleaned opener against the cleaned opener plus one questionable block is a two-cell ablation, an inexpensive way to learn whether that block is load-bearing.